Kenji writes the instructions for a tool that drafts property listings, and the drafts keep coming back vague. His prompt is one long paragraph in which directions and property details run together.

The "Prompt engineering techniques" module of the Claude Academy course "Claude on Google Cloud" teaches four ways to write better prompts. Following an opening lesson named "Prompt engineering", its lessons are "Being clear and direct", "Being specific", "Structure with XML tags" and "Providing examples". Kenji can use the first two on his loose wording, the XML tags lesson on his tangled paragraph, and the last one when he wants to include sample listings. The module finishes with the "Quiz on prompt engineering techniques", which takes 5 minutes and is Quiz 3 of 9 in the course.